**Storing a credential in an existing Managed Agents vault (Java)**

Once a Claude Managed Agents vault exists, it can be given a credential for an MCP server, such as Alice's Slack OAuth token. In the Anthropic Java SDK, the label and authentication details go into `CredentialCreateParams`. The destination vault is named by passing `vault.id()` ahead of those params, as the first argument of the beta method `vaults().credentials().create`.

```java
// oauth is a built BetaManagedAgentsMcpOAuthCreateParams
var params = CredentialCreateParams.builder()
    .displayName("Alice's Slack")
    .auth(oauth)
    .build();

var credential = client.beta().vaults().credentials().create(vault.id(), params);
```